Planning an experiment or drafting a research plan calls for finding the relevant papers, summarizing them and judging their worth. Claude can help with this work on a single article or across many articles taken together, returning insights with citations attached. The tool that supports this kind of literature review in Claude is Scholar Gateway, a Beta connector from Wiley that currently searches only Wiley content.